A request by type and period ("Find all invoices from Q4"), one by sender and date ("Show me emails from my boss last month"), one by topic ("Search for emails about the project deadline") and one combining read status with attachments ("Find all unread emails with attachments") all belong to the same helper agent. The "Email Agent Subagent Selection Guide", the `CLAUDE.MD` file of the email-agent demo in Anthropic's anthropics/claude-agent-sdk-demos repository, gives these four as examples for the `inbox-searcher` subagent.